The MCP Infrastructure Working Group, part of the Model Context Protocol project, has access and accounts within its scope. That area consists of organization invitations, team membership, permissions and account provisioning. It includes enabling authorized leads of MCP working groups to invite contributors to the organization and to manage access for their own groups. Contributors who cannot yet open pull requests are covered as well.